The bakery chain's order-forecast explainer has a valid SPIRE registration entry, yet the developer's test keeps failing. He connects to the host over SSH, runs `spire-agent api fetch jwt`, and reads `no identity issued`. He starts rechecking his Claude Console settings.

The shell is the likelier culprit. This message is the most common failure when verifying SPIFFE-based Workload Identity Federation for the Claude API. The SPIFFE Workload API attests the process that calls it, so the command receives a JWT-SVID (the signed identity token) according to who is running it. An unattested host shell gets `no identity issued`.

Run the command where the workload's registration entry applies. For a Kubernetes entry, that is inside a pod that satisfies the selectors and has the agent socket mounted, for example through `kubectl exec`. On a VM or bare-metal host, it is the user or process that matches the entry's `unix:` selectors.